Release day is close, and team lead Farida has time to repair only one kind of problem in her OpenUI5 app. A complete upgrade has to wait. UI5 Modernization, a claude.com marketplace plugin for modernizing SAPUI5 and OpenUI5 applications, lets her make a targeted fix by invoking an individual skill. Its listing gives these as examples:

```
/fix-deprecated-controls
/fix-js-globals
/fix-csp-compliance
/modernize-test-starter
```

The first handles deprecated control replacement, the second contributes to global namespace elimination, and the third handles CSP compliance. Farida picks the one that matches her problem and leaves `/modernize-ui5-app`, which launches the full five-phase workflow, for after the release. The plugin requires a UI5 project with `ui5.yaml` and a clean git working directory.